**Q: We run long Claude API sessions with the API's threshold compaction. I figured the preserved-thinking check always compares history all the way back to message one. Is that so?**

Not once a threshold compaction block exists. On models with preserved thinking, such as Claude Fable 5.1, the check that replayed thinking blocks match their conversation restarts its comparison of `messages` at the last threshold compaction block. Messages earlier than that block are left out. The restart concerns `messages` and the API's own threshold compaction; client-side compaction that rewrites earlier turns is an edit. When you compare captured requests with `prefix_diff.py`, it follows the same behavior and tells you when its comparison began from such a block.